An insurance firm mirrors its Claude Enterprise cloud session transcripts into a search index. Every hour it relists all sessions and refetches everything, because old sessions sometimes receive new messages.

The Compliance API's remote session list supports polling by activity. List every session once in the default order (`order_by=created_at`). After that, request `order_by=updated_at` with `updated_at.gte` (or `updated_at.gt`):

```bash
curl --fail-with-body -sS -G \
  "https://api.anthropic.com/v1/compliance/apps/sessions/remote" \
  -H "x-api-key: $ANTHROPIC_COMPLIANCE_ACCESS_KEY" \
  -H "anthropic-version: 2026-10-21" \
  --data-urlencode "order_by=updated_at" \
  --data-urlencode "updated_at.gte=2026-12-03T08:00:00Z" \
  --data-urlencode "limit=500"
```

This returns sessions active since the given time, least recently active first, with the same fields as the default order. On this endpoint, `updated_at` is the time of a session's latest transcript activity, so an old session with new messages shows up. Results can include sessions last active shortly before the time passed, so the indexer should accept those entries.